**Q: Does registration order matter for my own logging middleware if the Claude client also has refusal fallback? I'm fairly new to middleware chains.**

Yes. Register your logging middleware after the fallback middleware. An SDK middleware in that position sees every request, so it can write a log entry for each attempt: the first call and each retry on a fallback model.

For context, client-side fallback is a beta SDK middleware that resends a refused request to the models in a list that you supply. One call to `client.beta.messages.create` can therefore turn into several requests. If you need only a summary of the outcome, the response's `model` field and `fallback` blocks show which models ran.